**Q: Scope for editing Zoom Events ticket types and their signup questions?**

That is `zoom_events_ticket_types:write`, a Zoom classic OAuth scope described as "View and manage event ticket types". The Zoom plugin in Anthropic's knowledge-work-plugins repository lists five associated APIs for it in `skills/oauth/references/classic-scopes.md`. For ticket types themselves there are Create an event ticket type, Update ticket type for an event and Delete a ticket type. Zoom's term for the signup questions is registration questions, and two APIs change them: Update registration questions for an event and Update registration questions for ticket type.